A purchase request at a 3D-printing bureau says only "run the agent on our own machines," and the developer has to work out how much of the system that means. Claude Managed Agents (beta) has two similarly named options, and they differ in scope.

A self-hosted sandbox is an environment option. An environment is the configuration for where sessions (running agent instances) execute, and it can be either an Anthropic-managed cloud sandbox or a sandbox on your own infrastructure.

Self-hosted Claude Managed Agents is broader: the whole Managed Agents service runs on your own infrastructure.

If the bureau just wants the agent's commands and file work to happen on its hardware, a self-hosted sandbox is the setting to choose when creating the environment. If it wants to operate the entire service itself, it needs self-hosted Claude Managed Agents.